**Suppose Claude asks to `cat` a gigantic file through the bash tool. Can I pass the whole thing back and let the API keep what fits?**

The Claude API doesn't truncate tool results. If the `tool_result` block carrying the command's output makes the request oversized, the request is rejected. Your application has to cut large output before returning it to Claude. This Python helper keeps the first 100 lines and notes the original length:

```python
def truncate_output(output, max_lines=100):
    lines = output.split("\n")
    if len(lines) > max_lines:
        truncated = "\n".join(lines[:max_lines])
        return f"{truncated}\n\n... Output truncated ({len(lines)} total lines) ..."
    return output
```

Apply it to each command's output before you build the next request. Command output and file contents consume tokens, so trimming lowers that usage too.